Despite its name, `subject_prefix` matches exactly by default. It is a matcher on a federation rule in Workload Identity Federation, the feature that exchanges identity provider JWTs for Claude API access tokens. A value such as `system:serviceaccount:prod:worker` accepts only that subject. Prefix behavior begins only when the value ends in a trailing `*`, and then subjects starting with the text before the asterisk match. Any other matchers configured on the same rule must also pass before Anthropic accepts the JWT.